**Meeting minutes: quarterly review of Claude spending**

*Present:* platform, finance and developer tools leads. *Reporting today:* the legacy Usage and Cost API on our Claude Console organization.

**1. Lowering cost.** Platform noted that batch processing discounts batch requests by 50 percent. *Action:* list the jobs that could be submitted as batches.

**2. Prompt caching.** Nobody could say how well caching is working. The Claude Cookbook (platform.claude.com/cookbook) has a detailed implementation for measuring cache efficiency. Finance asked about the Cookbook's other examples, which are daily usage reports, cost attribution by workspace, budget monitoring with threshold alerts, and CSV export. *Action:* trial the cache and budget examples.

**3. Capacity per team.** Platform proposed capping an experimental workspace. The Rate Limits API sets workspace rate limits and also reads the limits configured for the organization. *Action:* read current limits first, then propose values.

**4. Claude Code by developer.** Two routes were discussed. The Usage and Cost Analytics API, in beta, gives per-user cost from its cost endpoint with `products[]=claude_code&group_by[]=actor`. The Claude Code Analytics API gives per-user estimated costs and adds productivity metrics. *Action:* developer tools to pull a sample from each.

**5. Scope of the total.** Finance asked whether the sum from `/v1/organizations/cost_report` is everything. It covers token usage, web search and code execution in USD. Priority Tier costs are excluded because of their different billing model, and Priority Tier usage is tracked as `priority` under `service_tier` in `/v1/organizations/usage_report/messages`. *Action:* add that caveat to the monthly pack.